`speed: "fast"` turns on fast mode for Claude Opus 5.5 on Claude Models on Google Cloud (Anthropic managed). Set it on a plain Messages request and leave out the `fast-mode-2026-02-01` beta flag. The field to add to the request body is:

```json
{ "speed": "fast" }
```

Claude Fable 5.2 and Claude Mythos 5.2 have fast mode on this platform too, in Messages API requests. Managed Agents is narrower: there, Claude Opus 5.5 is the only model with fast mode on this platform.